`/sourcegraph:sg-search` is a slash command in the Sourcegraph plugin for Claude Code. It runs a Sourcegraph search, and the query can be written either in natural language or in keyword syntax.

```
/sourcegraph:sg-search
```

The plugin's marketplace listing illustrates the command with the query "find all callers of parseConfig across our Go services". The `SOURCEGRAPH_ENDPOINT` and `SOURCEGRAPH_ACCESS_TOKEN` environment variables are set first.